"Use the pdf library to process the file" is the entire guidance an auction house's developer gave Claude for reading consignment catalogs. The sentence names no package and takes for granted that one is present.

That is the pattern to avoid in an Agent Skill, a set of instructions and files that Claude uses in a code execution environment. A Skill should be explicit about its dependencies, naming the package and showing its use in Python:

````markdown
Install required package: `pip install pypdf`

Then use it:
```python
from pypdf import PdfReader
reader = PdfReader("file.pdf")
```
````

Where the Skill runs affects the install step. On claude.ai, packages can be installed from npm and PyPI. The Claude API environment has no network access and no runtime package installation, so she must verify there that the package is already available.